After a customer links, the work continues: you may want to review their usage, end the link, restore it later, shift them to a different organization, or move them off their API key. An app owner handles this from the Claude Console and from the app's back end. These tasks belong to linked billing in Claude Platform OAuth, which Anthropic provides as a Beta Service. Because it is prerelease software, it might not suit production, and its behavior, parameters and endpoints may change while the beta lasts.